Retention policy has to come from somewhere other than the tool that manages matter folders in Anthropic's privacy-legal plugin (claude-for-legal repository). A closed matter is archived under `matters/_archived/<slug>/` rather than deleted, so the act of closing removes no files. The component in question, the matter-workspace skill, names enforcing retention as something it does not do and places the policy outside its scope.